**Decision guide: background work and idle sessions in Claude Code 2.1.337**

Three changes in Claude Code 2.1.337 (December 4, 2026) affected when work leaves the foreground and when a session is let go. Find the case that matches yours.

**A skill is running and you want it out of the conversation.**
Use "Run in background", which the release added for a running skill. It applied to Desktop, cloud and Remote Control sessions. It was not offered on third-party providers.

**You write a skill that should remain in the conversation.**
Put this line in the skill's frontmatter, the settings block at the top of the skill:

```yaml
background: false
```

**You want to use ← or `/background` on a session.**
Check how the session is signed in. Both were changed to refuse a session when two conditions hold together: the session uses `CLAUDE_CODE_OAUTH_TOKEN` from your shell, and your saved login belongs to another organization. If you meet a refusal, look at that variable and at the organization of your saved login.

**You operate a self-hosted runner and sessions sit with no work.**
Review the value of `--release-idle-session-min`. From this version, a session that was re-opened with nothing to run was released at that setting if that came sooner. The `ready_idle_sessions` metric counts sessions of this kind.

The first three cases concern a person at a session or the author of a skill. The fourth applies only to self-hosted runners.